Program availability sets a boundary on what a linked cloud account can do. The link proves that your organization administers an AWS account, Google Cloud project, or Azure subscription, so that approved Anthropic programs can apply to Claude there. It can't make a program work on a platform that doesn't offer that program. For the Cyber Verification Program, the Claude Help Center lists the platforms that offer it.